For a new skill in Claude Code, the preferred layout is a directory named after the skill with a SKILL.md file inside it:

```
.claude/skills/<name>/SKILL.md
```

The `skill-development` skill describes this format. An older arrangement is loaded in exactly the same way and differs only in how the files are laid out. That older arrangement is the `.claude/commands/` directory, which the command-development skill in Anthropic's plugin-dev plugin calls a legacy format.